**Persisting mid-conversation `role: "system"` messages**

A mid-conversation `role: "system"` message becomes part of the conversation once it is sent to the Claude API. On models with preserved thinking, including Claude Fable 5.2 and Claude Mythos 5.2, later `thinking` blocks are checked against a record that contains it. Store the message with the transcript and replay it on later requests. The rule covers every such message, turn-scoped or plain, and it applies to sub-agent transcripts too.

```json
{"role": "system", "content": "Primary working directory: /repo/worktrees/x (was /repo)"}
```